A supplier's master agreement lands in Owen's inbox. As the company's commercial counsel, he needs to know where it departs from his team's standard positions, what wording to send back, and who has to approve.

The review command of the Commercial Counsel plugin (`commercial-legal`) in Anthropic's claude-for-legal repository answers all three questions. Owen runs it on the contract file, as in the README's example:

```
/commercial-legal:review vendor-msa.pdf
```

The output is a deviation-by-deviation memo against the team's playbook, the set of contract positions captured during setup. The memo includes specific redline language, meaning proposed edits to the contract text, and a named approver. The same command handles vendor agreements, NDAs and SaaS subscriptions. Owen treats the memo as a draft for attorney review, which he verifies before deciding anything.